**What URL do I send Messages requests to when using Claude Models on Google Cloud (Anthropic managed)?**

Start from the workspace-scoped base URL, which names your Google Cloud project, a location and your Anthropic workspace:

```text
https://claude.googleapis.com/v1/projects/{project}/locations/global/workspaces/{workspace}/invoke
```

Then append the ordinary Claude API path. For the Messages API, that gives:

```text
https://claude.googleapis.com/v1/projects/{project}/locations/global/workspaces/{workspace}/invoke/v1/messages
```

Put your project ID in place of `{project}` and your workspace ID, which begins with `wrkspc_`, in place of `{workspace}`. Notice that `v1` appears twice in the full address: once at the start of the base URL, and once after `invoke` as part of the Claude API path. Organization-level, user profile and compliance routes are the exception, because they use a base URL without the workspace.